`max_tokens` (`maxTokens` in Java and PHP, `MaxTokens` in C# and Go) should rise by about 16,000 for coding, agent and document workloads that ran without thinking and now target Claude Sonnet 5.6. The figure applies at `low` effort. The extra room is needed because thinking can't be disabled on Claude Sonnet 5.6 and it uses output tokens. For these three kinds of Messages API workload, the recommendation is to move to the new model.